**Won't default-workspace rows have a null `workspace_id`?**

*I want to join our request logs to usage data by workspace. From experience, default-workspace usage shows up as `null`, so the join would break. Still true?*

That depends on which API you query. The legacy Usage and Cost API reports show `null` for the default workspace's `workspace_id`. Rows from the Usage and Cost Analytics API carry the default workspace's real `wrkspc_` ID, the same one that Claude API responses return.

So log the `anthropic-workspace-id` response header for each request. Its value confirms which workspace's usage, cost, and rate limits that request counted toward. Then match it against the `workspace_id` field in Usage and Cost Analytics API rows, and the join holds for the default workspace and for the workspaces you created.